**What does calling the posture endpoint save or alter on Anthropic's side?**

*I want to experiment with the Compliance API's Security posture endpoint, but I'm nervous. Does each call file a result somewhere or close out attestations?*

Neither. A call to `GET /v1/compliance/organizations/{organization_id}/security_posture` stores no result, and it ends no attestation (the record shown in a control's `attestation` field). To compare results over time, save the responses yourself.

A call can still record something: one `compliance_api_accessed` activity. That happens with a key for the parent organization, or a key for a single organization on Claude Enterprise, when the request passes the key, scope and version checks without a query parameter. Calls also count against rate limits, and a used-up limit returns 429.